**When Claude Code falls back to a non-streaming request and it times out, can I limit how often it tries again? And how does my SDK host know the thing is still alive?**

Both points were addressed in Claude Code 2.1.285. For the retries, it added the environment variable `CLAUDE_CODE_NONSTREAMING_TIMEOUT_RETRIES`, which caps the re-sends of a non-streaming fallback request that timed out.

For liveness, the SDK now gets a signal while such a fallback request is in flight: a `ping` stream event arrives every 30 seconds. Two conditions apply. Partial messages must be on, and the pings are sent on the Anthropic API, Claude Platform on AWS and gateways.